**If I run /deadlines in the law school clinic plugin with no options, what happens?**

You get the report. In the `/deadlines` skill of the legal-clinic plugin (GitHub repository anthropics/claude-for-legal), `--report` is the default mode, so a bare `/deadlines` behaves like `/deadlines --report`. The skill reads the clinic's deadline ledger at `~/.claude/plugins/config/claude-for-legal/legal-clinic/deadlines.yaml` and builds a rollup that spans every case. The report begins with three counts: active deadlines, overdue deadlines, and deadlines due within the next 7 days. The opening lines of the template are:

```markdown
# Deadline Report — [today]

**Active deadlines:** [N]
**Overdue:** [N] ⚠️
**Due this week (next 7 days):** [N]
```